Suppose a site such as `ads.example.com` has to be shut off for all agents in a multiagent Claude Managed Agents session that is already under way. Roster agents' own domain lists cannot carry the change, because they stay as defined at session create. The coordinator's lists can, and roster agents are bound by whatever those currently say. Each thread picks up the new `web_search` or `web_fetch` filter at its next turn. The mechanism is a session tools update, made while the session is idle.